**Finding which mod returned an invalid setting**

To trace a refused settings value in Claude Code, first compare what your mod returns with the key's settings reference entry and correct it if it isn't allowed. When it is allowed, a different mod's `settings.read` hook is responsible. Disable other mods singly (an administrator does this for ones your organization deployed), and after each, restart with the session's original flags and a new log path:

```bash
claude --debug-file ./settings-read-2.log
```

Check every fresh log for `the answer for <key> is no value the key can hold`.